Polywhaler's trade score, a 0 to 100 rating of one Polymarket buy, "is about the buy, not the trader," according to the plugin's listing in the Claude marketplace. A specialist can score high on a routine bet, and a high score is not evidence of insider trading. The listing describes the score as an algorithmic estimate from public trading activity, not a finding about any person and not financial advice.